**Field reference: the Claude API's response to a rejected beta**

The `anthropic-beta` request header turns on experimental Claude API features by name. Sending `anthropic-beta: invalid-beta-name` produces HTTP status `400` and this JSON:

```json
{
  "type": "error",
  "error": {
    "type": "invalid_request_error",
    "message": "Unexpected value(s) `invalid-beta-name` for the `anthropic-beta` header. Please consult our documentation at platform.claude.com/docs or try again without the header."
  },
  "request_id": "req_011CcnGfC9fELffo2EALu4Wd"
}
```

| Path | Level | Content |
| --- | --- | --- |
| `type` | top | The value `error` |
| `error.type` | nested | `invalid_request_error` |
| `error.message` | nested | "Unexpected value(s)", then the refused name in backticks, then advice |
| `request_id` | top | An identifier that starts with `req_` |

Two fields share the key `type`, and they mean different things. The outer one marks the body as an error, and the inner one gives the kind of error. The refused beta has no field of its own: it appears inside the text of `error.message`. The `request_id` is a sibling of `error`, so the path `error.request_id` doesn't lead to it.

Two conditions trigger this `400` with `invalid_request_error`. In the first, the header contains a beta name that isn't valid. In the second, the header names a beta to which the calling organization has no access.

Code that calls the API through the client SDK can handle such failures with the SDK's typed exceptions. For the API's HTTP status codes, the general shape of error responses and request IDs, the Claude API errors page is at https://platform.claude.com/docs/en/api/errors.